`allowed_inference_geos` (the geos a workspace may use for model inference) and `default_inference_geo` (its fallback geo) are set through Claude Platform's Admin API by nesting them in a `data_residency` object. The object goes in a Create Workspace or Update Workspace request. Because an update keeps the value of any field left out, this body fragment changes the fallback alone, provided `"us"` is an allowed geo:

```json
{
  "data_residency": {
    "default_inference_geo": "us"
  }
}
```